**The Snowflake Cortex Code plugin only forwards prompts, right? No commands of its own?**

That's not right. Forwarding is the main job of the Snowflake Cortex Code plugin for Claude Code, which automatically routes Snowflake prompts to Cortex Code for execution, but it supplies two further kinds of tools. It provides slash commands for two purposes, code review and task delegation. It also includes skills that cover three areas, named in its claude.com marketplace listing as "routing, run, and setup." So a Claude Code user who installs it gets commands and skills along with the automatic routing.